`GET /v1/user_profiles/{id}` tells a back end whether a customer is linked to a Claude Platform OAuth app (beta). The path takes the customer's user profile ID, the `oauth_app_id` query parameter takes the app's client ID, and the request carries the `user-profiles-search-2026-08-30` beta header. Authentication is as the app's operator service account, whose access token is in `ANTHROPIC_AUTH_TOKEN` in this cURL call:

```bash
curl "https://api.anthropic.com/v1/user_profiles/uprof_01HV9Z?oauth_app_id=clid_01ABcDeFgHiJkLmNoPqRsTuV" \
  -H "authorization: Bearer $ANTHROPIC_AUTH_TOKEN" \
  -H "anthropic-version: 2026-10-21" \
  -H "anthropic-beta: user-profiles-search-2026-08-30"
```